# Troubleshooting failed requests in the Anthropic Java SDK

**A Claude API call throws at run time, although the compiler never asked for a `catch`.**
The exceptions that the Java SDK uses for failed requests are unchecked. Each is a subclass of `AnthropicException`. The cause can be a connection failure or an error response returned by the API, among other cases. Add the handler yourself.

**You need the headers of an error response.**
Every exception that stands for an API error response extends `AnthropicServiceException`. Catch that class and call `headers()`.

```java
try {
    Message message = client.messages().create(params);
} catch (AnthropicServiceException e) {
    IO.println(e.headers().values("retry-after"));
}
```

**The `retry-after` value won't assign to a single `String`.**
`e.headers().values("retry-after")` gives a list that holds the header's values. Read the entries from that list.

**You want to report a request to Anthropic and need its identifier.**
The identifier is the `request-id` response header. Make the call through `withRawResponse()`, which yields a raw response of type `HttpResponseFor<Message>` from `com.anthropic.core.http`, and then call `requestId()`.

```java
HttpResponseFor<Message> message = client.messages().withRawResponse().create(params);

Optional<String> requestId = message.requestId();
```

The result is an `Optional<String>`, so unwrap it before you print or store it. Put the ID in your report.

In these snippets, `client` is an `AnthropicClient` and `params` is a `MessageCreateParams`. `IO.println` follows JDK 25 style, and on earlier JDKs you write `System.out.println`.